**Q: Is there one global switch that decides whether prompts show up in my Claude API OpenTelemetry traces?**

No, the choice is made in several independent places. In OpenTelemetry tracing for the Claude API, the setting is called the content mode, and it determines whether spans (the individual steps of a trace) include model prompts and responses. Every destination that the API exports traces to has a content mode of its own, and so does every Anthropic SDK client in your application. You pick the mode for a destination when you add that destination, and you pick it for an SDK client when you configure the SDK. If you run both API tracing and SDK tracing, check the mode in both places.